**Experienced with tool loops, new to task budgets. Is cumulative request size a fair proxy for budget consumed?**

No, the two figures diverge. A Claude task budget (beta, header `task-budgets-2026-03-13`, on supported models such as `claude-opus-5-6`) drops only by generated tokens and unseen content, while the payload grows because each request repeats the history.

In Anthropic's three-request example, payloads went from about 20 to about 7,800 to about 13,000 input tokens, about 20,820 in total. The budget was charged 5,000, 6,800 and 7,200 tokens, or 19,000 overall. The first request cost far more than its payload, and the third cost much less. Rather than mirroring the countdown client-side, set a generous budget and let the model pace against it.